After every policy edit, an engineering manager at a fintech startup posts "everyone please restart" in the team channel. Developers find the interruptions annoying, and most of them are unnecessary.

Most changes to Claude Code managed settings, the policy an organization deploys to developers' machines, reach a running session without a restart. The timing depends on the delivery mechanism. Server-managed settings are polled hourly, MDM or OS-level policy and the Windows HKCU registry are checked every 30 minutes, and file-based policy reloads when a file changes.

Some changes wait for the next session start: `forceRemoteSettingsRefresh`, `requiredMinimumVersion`, some server-managed settings, and some user-editable keys. A new or changed `policyHelper` entry waits for the next launch. If she raises `requiredMinimumVersion`, for instance, sessions that are already open don't pick it up until developers start new ones.